A solo developer who builds tutoring software wants students to join video lessons from inside her Mac desktop app, and she is unsure how to divide the code before writing any of it.

The partner-built Zoom plugin for Claude, in the GitHub repository anthropics/knowledge-work-plugins, answers this in the macOS architecture reference of its Meeting SDK skill. That reference describes four layers for a macOS Zoom Meeting SDK app:

1. **App shell**: the AppKit/Swift UI integration layer.
2. **Meeting coordinator**: the join/start state machine.
3. **SDK service/controller layer**: the `ZoomSDK` class plus service delegates.
4. **Backend signing/token service**.

Following this model, she puts her interface code in the shell and the logic for joining or starting a lesson in the coordinator. Work with `ZoomSDK` and its delegates goes in the third layer. Signing and tokens go to the backend, which the reference says isolates security logic from the desktop client.